Months after launch, a market-research firm finds that old survey exports are still among its uploaded files. Each one was uploaded with `client.beta.files.upload({ file })` in the TypeScript SDK, mounted into a Claude Managed Agents session for analysis, and then forgotten. The team believed that cleaning up a session cleaned up its files.

Only part of that is true. Session creation makes a session-scoped copy of the file under a different ID, and that copy is garbage-collected with the session. The original upload is separate and remains until you delete it.

The fix is to keep the ID that the upload returned and call `files.delete(uploaded.id)` once the firm has no further use for the export. Pass `uploaded.id`, not `session.resources[0].file_id`, because the latter identifies the session's copy. Exports that the firm wants to keep need no action.